An open-source maintainer has an hour to improve the context file that Claude Code reads in her project, and she wants to know which qualities count most.

The claude-md-improver skill, from the CLAUDE.md Management plugin in anthropics/claude-plugins-official, evaluates each CLAUDE.md file with a quick assessment checklist of six weighted criteria:

| Criterion | Weight | Check |
|---|---|---|
| Commands/workflows documented | High | Are build/test/deploy commands present? |
| Architecture clarity | High | Can Claude understand the codebase structure? |
| Currency | High | Does it reflect current codebase state? |
| Actionability | High | Are instructions executable, not vague? |
| Non-obvious patterns | Medium | Are gotchas and quirks documented? |
| Conciseness | Medium | No verbose explanations or obvious info? |

Four criteria carry High weight and two carry Medium, so a missing build command falls under a heavier criterion than a wordy paragraph does. The detailed rubrics are in the skill's `references/quality-criteria.md`.